**My understanding is that after I tag @Claude on a request in a Slack thread, the progress and the result both show up in that same thread. Correct?**

Yes. With Claude Tag in Slack, the feature for handing Claude work from a channel it has been added to, tagging @Claude on a request in a thread leads to three things. Claude posts a checklist in the thread, it keeps that checklist updated, and it shares the result in the thread as well. The changelog announcement for Claude Tag illustrates the feature with a Slack thread in which Mila tags @Claude for a feedback summary and Claude replies with three top themes.